**Right-clicking in a browser through the beta Messages API**

A right-click in the browser can be aimed either at a coordinate in the viewport or at a page element named by its reference, such as `ref_7`. The Claude Platform's beta Messages API supports both forms with a single tool in its browser toolset. Calls to it arrive with `toolset_name` set to `"browser"` and an input of type `BetaBrowserRightClickInput`, and the tool's name is `right_click`.